People whose setups were safety-critical or otherwise sensitive were not the testers Anthropic wanted when it opened its browser extension to outside users in August 2025. The company asked for trusted testers without such setups who were also at ease letting Claude take actions in Chrome on their behalf. Those were the criteria Anthropic stated for the Claude in Chrome pilot, announced on August 25, 2025.